The closing-checklist skill in Anthropic's claude-for-legal corporate-legal plugin states three limits on itself. It does not obtain consents, file forms or draft documents; it tracks that those things need to happen. It does not decide what is blocking, because the purchase agreement decides that and the skill reads the agreement. Its third limit reads: "It doesn't close the deal. It tells you when you can."